The Text Completions API is removed in version 1.x of the `anthropic` Python SDK. It was available in 0.x, so projects upgrading from that line have to find and edit any code that still uses it. Four identifiers mark such code: `completions.create`, `HUMAN_PROMPT`, `AI_PROMPT` and `max_tokens_to_sample`. Repeating the search after the edits verifies that no SDK call site was missed.

```bash
rg -n -F -e completions.create -e HUMAN_PROMPT -e AI_PROMPT -e max_tokens_to_sample
```